**Quick one: with the `ant` CLI, how do I print no more than ten org members? `--max-items`?**

Use `--limit` for this command:

```bash
ant beta:organization:users list --limit 10
```

That returns at most 10 members. The `ant beta:organization` commands are the CLI's interface to Anthropic's Admin API, and five of its lists treat `--limit` as a cap on the results: members, invites, workspaces, workspace members and API keys.

Your guess matches the convention on most other `ant` list commands, where `--max-items` is the cap and `--limit` only sets the page size. The Admin API lists named above are the exception. Keep that in mind in the other direction too: a `--limit` added to one of these five lists as a page-size tweak will cut the output short.